`POST /v1/organizations/telemetry_destinations` is the Claude API endpoint that registers an OpenTelemetry destination for an organization. A destination is an OTLP/HTTP endpoint that receives exported spans. The request body must carry two parameters: `endpoint_url`, the collector's base URL, and `workspaces`, which says which workspaces the destination covers. The `display_name`, `headers` and `traces` parameters can be omitted, and so can the `anthropic-version` request header.

```
POST /v1/organizations/telemetry_destinations

{
  "endpoint_url": "https://gateway.example.com",
  "workspaces": { "type": "all" }
}
```